**Where does the prompt go when creating a Managed Agents deployment?**

*I've used chat-style APIs for a while and looked for a top-level prompt field on `/v1/deployments`. How does each session learn what to do?*

The task travels in `initial_events`, the array of events that the Claude API's Managed Agents beta sends to every session right after the deployment creates it. To give an instruction, add an event of type `user.message` and put a text block in its `content` array:

```json
"initial_events": [
  {
    "type": "user.message",
    "content": [
      {"type": "text", "text": "Compile yesterday's orders into report.md."}
    ]
  }
]
```

Note that `content` is an array of blocks, so even a single sentence gets wrapped as `{"type": "text", "text": "..."}`. The array of events needs at least 1 entry and accepts at most 50.